**A missing `nextCursor` in MCP**

`nextCursor` is the optional field that a Model Context Protocol (MCP) server adds to a list response when more results exist. When the field is missing, clients SHOULD treat that as the end of results, per the 2026-07-28 specification. The same guidelines say that clients SHOULD support both paginated flows and non-paginated flows. An empty string value does not count as missing, since it is a valid cursor.